**Surrounding a short debugging task with context**

A request to debug 500 errors on login fits on one line, but it can be paired with much more. Claude Code can also receive details of the environment, the complete errors, the browser console output, steps to reproduce, expected against actual behavior, the code files involved, visual and additional context, and the fixes already attempted. Anthropic demonstrates this combination in the appendix of its guide "Scaling agentic coding across your organization", under the name "content-rich prompt example".